A lecturer named Kofi has a slide deck exported as a PDF. He wants one picture per slide for his course page, and he would also like to see how much text each page carries.

Both jobs use the same loop. The pdf skill reference of the research agent in Anthropic's claude-agent-sdk-demos repository iterates over a pypdfium2 document with `for i, page in enumerate(pdf):`. pypdfium2 is a Python binding for PDFium, Chromium's PDF library.

```python
import pypdfium2 as pdfium

pdf = pdfium.PdfDocument("document.pdf")

for i, page in enumerate(pdf):
    bitmap = page.render(scale=1.5)
    img = bitmap.to_pil()
    img.save(f"page_{i+1}.jpg", "JPEG", quality=90)

for i, page in enumerate(pdf):
    text = page.get_text()
    print(f"Page {i+1} text length: {len(text)} chars")
```

The first loop renders every page at `scale=1.5` and saves it as a JPEG with `quality=90`. The second extracts each page's text with `page.get_text()` and prints its length. Using `i+1` numbers the pages from one.